When and why the prompt cache last missed are both visible to a Claude Code status line script. The time, in epoch seconds, is `prompt_cache.last_miss_at`, which stays `null` until a miss occurs. From Claude Code v2.1.260, the likely reason for the latest miss is `prompt_cache.last_miss_cause`, and a per-cause tally of the session's diagnosed misses, using identical cause names, is `prompt_cache.miss_causes`.

```json
"miss_causes": {
  "tools_changed": 2
}
```